Each job in the Python code of the Long-Horizon Coding Agent Demo (Anthropic's unmaintained AWS re:Invent 2025 repository) has its own file. Heartbeat and metrics are handled by `src/cloudwatch_metrics.py`, GitHub API operations by `src/github_integration.py`, and Git commit and push logic by `src/git_operations.py`. Managing the agent session, by wrapping the Claude SDK, falls to `claude_code.py`. Cloning the repository and getting the agent running is the role of the main orchestrator, `bedrock_entrypoint.py`.